The test-only period of a new Enterprise Frontier Safeguards (EFS) workspace ends 10 minutes after the first new object arrives under `safeguards-data/slab/` in your organization's folder of the bucket. The rule is part of the EFS beta setup on Claude Models on Google Cloud (Anthropic managed). While the period runs, the workspace receives test requests with no sensitive data and nothing else, and your existing workspaces keep handling your traffic. If another workspace already sends data to that bucket, ask your Anthropic account team before real traffic, since new objects then don't show that the change took effect.